Tool-result clearing (`clear_tool_uses_20250919`, beta `context-management-2025-06-27`) keeps an agent's context window bounded in the Claude API at no inference cost, because it is a mechanical edit to the message list. A bounded window avoids the hard context-limit cutoff and also context rot, the decline in recall accuracy as tokens accumulate. The feature has two limits. It does nothing for content that isn't a tool result, such as the agent's own reasoning or user messages, and it provides no persistence across sessions.